**After years of dry shift reports I have to ask: is any humour permitted in what the oncall-handoff skill produces?**

A little. The report template for the `oncall-handoff` skill, in Anthropic's claude-tag-oncall plugin, allows one dry aside, and only "where the numbers have already earned it". That means a single remark, placed where the figures already support it. The template gives only this short version and says the full rule lives in step 4 of the skill itself. One place is off limits regardless: the guidance for the TL;DR, the two-sentence summary near the top of the report, ends with "No jokes here."